# The nav-tieout Skill: Purpose and Design

Anthropic's GitHub repository anthropics/financial-services includes a statement-auditor agent plugin, and one of that plugin's skills is nav-tieout, defined in `plugins/agent-plugins/statement-auditor/skills/nav-tieout/SKILL.md`. Its subject is the statement that a fund sends to an LP (limited partner, an investor in the fund). The skill ties that statement to the fund's NAV (net asset value) pack: it rebuilds the LP's capital account from the NAV components and flags any line that doesn't agree. It is meant for use before LP statements are distributed.

Two inputs are needed. One is a generated LP statement. The other is the NAV pack for the period, which Claude reaches via the nav MCP (Model Context Protocol) connection. With both in hand, Claude is told to recompute the capital account independently and then compare the result with the statement line by line.

The two inputs do not carry equal weight. The skill states the rule directly: "The generated statement is the thing under test." It continues: "The NAV pack is the source of truth." When the two disagree, the statement is the document in question.

The tie-out ends in a report with three parts: a pass or fail for each line, the recomputed values shown alongside the statement values, and a list of flags. Correcting the statement is outside the skill's job. Claude is instructed not to edit it, because the publisher acts on the flags after review.